Quality reviewers at an auction house open a tooltip to see why Claude suggested a starting bid, and the tooltip is always empty. The PHP code finds a thinking block in the Claude Fable 5.2 response, yet `$block->thinking` holds no text.

Nothing is broken in the loop. Thinking display defaults to omitted, which yields empty thinking text, on Claude Opus 4.7+, Sonnet 5+, Fable 5/5.1/5.2 and Mythos 5/5.1/5.2. Readable text is opt-in: the Anthropic PHP SDK request adds `'display' => 'summarized'` to the `thinking:` array.

```php
$message = $client->messages->create(
    model: 'claude-fable-5-2',
    maxTokens: 16000,
    thinking: ['type' => 'adaptive', 'display' => 'summarized'],
    messages: [
        ['role' => 'user', 'content' => $lotDescription],
    ],
);
```

With that key present, `$block->thinking` carries summarized thinking text, and the tooltip has something to show.